**Design note: a quarterly model inventory for a service on the Claude API**

*Context.* Our organization is verified through one of Anthropic's verification programs, which Claude Mythos 5 (`claude-mythos-5`) requires. We use that model for defensive cybersecurity work and Claude Opus 5.6 for other tasks. Each quarter, someone refreshes an inventory with one row per model.

*Lifecycle columns.* Every row records whether the model is still active and which retirement commitment applies to it. Both values come from "Model deprecations" at https://platform.claude.com/docs/en/about-claude/model-deprecations. We chose it because it lists lifecycle status and retirement commitments for every Claude model, so a single visit fills these columns for all rows, including any model we add later. Today the Claude Mythos 5 row reads "Active (verification required)" with retirement not sooner than June 9, 2027.

*Cost columns.* Base input and output rates are not enough, because some of our jobs run through the Batch API and others use prompt caching. The full price list at https://platform.claude.com/docs/en/about-claude/pricing includes batch discounts and prompt caching rates, and we copy both from there. For Claude Mythos 5 the figures are $10 input and $50 output per million tokens (MTok), a 50% Batch API discount on input and output, $12.50 / MTok for a 5-minute cache write, $20 / MTok for a 1-hour cache write, and $1 / MTok for a cache read.

*Rejected alternative.* A shared cache-read percentage for the whole inventory would be wrong, since that rate depends on the model. Claude Mythos 5 charges 10% of its base input price for a cache read, while Claude Opus 5.6 charges 5%. Each row therefore holds its own value.